**When a new token helps with a forbidden MCP tunnel setup**

Organization restrictions such as the IP allowlist or Tenant Restrictions can block MCP tunnel setup in Claude Enterprise, and replacing the token does nothing for them. Check them when a 403 carries a message other than these two. `Tunnel management API is not enabled` goes to the Anthropic account team. Rerunning setup with a new token is the step when a different API key was stored or the plan or compliance configuration excludes tunnels, which the log reports as 403 `Permission denied`.